When pull request reviews from Claude Code's Code Review need to be more or less thorough, or need to run at different times, the person to ask is an Owner. For thoroughness, the Owner changes the review level. For timing, the Owner changes the setting named **Review runs**. Changing what gets flagged is handled separately, by committing instructions such as a `REVIEW.md` file to the repository.